The Zoom plugin's reference "Interview Answer: Routing with zoom-general" ends its four-step short answer with a rule for unclear queries: "If ambiguous, ask one disambiguation question before locking the chain." The chain is the sequence of skills chosen for a query, beginning with the `zoom-general` triage skill. This instruction to Claude applies only when the query is ambiguous, and it calls for a single question. The plugin is partner-built and sits in the anthropics/knowledge-work-plugins repository.